**Getting analytics and recordings for Zoom Phone call queues**

Recordings for a particular Zoom Phone call queue come from GET `/phone/call_queues/{callQueueId}/recordings`, whose operation ID is `getCallQueueRecordings`. Analytics sit outside the `/phone/call_queues` path, at GET `/phone/call_queue_analytics`, with the base URL `https://api.zoom.us/v2` in front. The Zoom plugin for Claude in Anthropic's knowledge-work-plugins repository summarizes that endpoint in its Zoom Phone API reference as "List call queue analytics" and names it `callqueueanalytics`.